**Two configuration values that changed on May 21, 2025**

Logging every request in Claude Code moved from `DEBUG=true`, which was removed, to `ANTHROPIC_LOG=debug`. On the same date, anyone who identified a Bedrock model by its ARN (Amazon Resource Name) needed to replace the escaped slash `%2F` with a plain `/`. That rule covered both `ANTHROPIC_MODEL` and `ANTHROPIC_SMALL_FAST_MODEL` and was flagged as a breaking change. The release responsible for the two changes was Claude Code 0.2.125.